Before mapping his archive's records, a county historian wants to see what actually changes when Claude is given extracted relationships instead of a bare question.

The Claude Cookbook knowledge graph guide shows a side-by-side run. It asked `claude-sonnet-5-5`, "Which locations are connected to people who were part of Apollo 11, and how?" Without graph context, the model listed many birthplaces, schools and mission sites from pretraining, including Wapakoneta, Purdue University and Tranquility Base.

Given the 2-hop neighborhood of the Apollo program node as text triples, it named the Moon as the only location directly linked to the crew, citing edges such as `(Buzz Aldrin) --[walked on]--> (Moon)`. It listed Kennedy Space Center separately, as an indirect chain through the Apollo program. It also reported gaps: no explicit "part of" edge for Neil Armstrong, and no edge linking Michael Collins directly to a location.